# Comparison: enabling EFS at workspace creation or afterward

The Claude Console offers two routes for turning on Enterprise Frontier Safeguards (EFS, beta) on Claude Models on Google Cloud (Anthropic managed). Which one applies depends on whether you can select the **Enterprise Frontier Safeguards** card while creating the workspace.

| | At creation | Afterward |
| --- | --- | --- |
| Applies when | The card is selectable | The card isn't selectable and you have no Legacy Zero Data Retention (ZDR) arrangement |
| Where you select the card | Workspaces page | Data retention page, switched from **Organization** to the new workspace |
| What commits the settings | Creating the workspace | One save, after the card, storage and any key are chosen |

Both routes start with a new workspace at platform.claude.com/settings/workspaces, however many you already have, and neither works for the Default Workspace. Both need your bucket under **Sealed Safety Data storage** and the same bucket under **Safety Case and Transcript storage**, plus your customer-managed key if you use one. On either route, hold back requests until you reach the step that checks your setup.

An organization with Legacy ZDR has only the first route. If the card isn't selectable during creation, it shouldn't create the workspace at all.

A blocked card gets the same response for that organization and for anyone who can't select the card on the Data retention page. Verify that the bucket passed **Test setup**, and contact the Anthropic account team if it did.